Can a hosted agent's tools run on the developer's own worker? In Claude Managed Agents they can. Ordinarily Anthropic provisions a sandboxed container for every session (one run of the agent), and the tools execute inside it. A developer who already has a worker and wants the tools to execute there replaces that arrangement through the environment, the configuration that defines where the agent runs. The environment kind that does this is named `self_hosted`.